**Q: I've been reading the cowork-plugin-customizer files, and I'd normally add a "None" or "Other" choice to any multiple-choice prompt. Why does this skill rule those out?**

The skill's `search-strategies.md` reference, in Anthropic's knowledge-work-plugins repository, gives the reason. It says that AskUserQuestion, the tool for asking the user questions, always includes a Skip button and a free-text input box for custom answers. Because both are always present, the reference tells Claude not to include `None` or `Other` as options.

The note appears with the instruction for when no knowledge MCPs are configured, in which case Claude is told to skip automatic discovery and go directly to AskUserQuestion for all categories.